**Questions and Answers: Design, Participants and Intervention in the Protocol Outline**

These answers describe the fixed table of contents used by the clinical-trial-protocol skill, a Claude Code skill in Anthropic's anthropics/healthcare repository.

**Where are dose topics found?** In two places. Justification for Dose is 4.3, within Study Design, alongside 4.1 Overall Design, 4.2 Scientific Rationale for Study Design and 4.4 End of Study Definition. Dosing and Administration is 6.1.2, which follows 6.1.1 Study Intervention Description under 6.1 Study Intervention(s) Administration.

**Which section covers who joins the study?** Section 5, Study Population, lists 5.1 Inclusion Criteria, 5.2 Exclusion Criteria, 5.3 Lifestyle Considerations, 5.4 Screen Failures and 5.5 Strategies for Recruitment and Retention.

**What else is in Section 6, Study Intervention?** It has five subsections in total. After 6.1 comes 6.2 Preparation/Handling/Storage/Accountability, with parts on acquisition and accountability; formulation, appearance, packaging and labeling; product storage and stability; and preparation. Next are 6.3 Measures to Minimize Bias: Randomization and Blinding, 6.4 Study Intervention Compliance and 6.5 Concomitant Therapy, which contains 6.5.1 Rescue Medicine.

**Is there a heading for participants who stop or leave?** Section 7 provides three: 7.1 Discontinuation of Study Intervention, 7.2 Participant Discontinuation/Withdrawal from the Study and 7.3 Lost to Follow-Up.

**How is Section 8 organized?** Study Assessments and Procedures has four parts: Efficacy Assessments (8.1), Safety and Other Assessments (8.2), Adverse Events and Serious Adverse Events (8.3) and Unanticipated Problems (8.4). Under 8.4 are 8.4.1 Definition of Unanticipated Problems (UP), 8.4.2 Unanticipated Problem Reporting and 8.4.3 Reporting Unanticipated Problems to Participants.